**`/v1/organizations/apps/projects/{claude_project_id}/tags`**

This path in the Claude API's beta Organization endpoints holds the tags of one project, identified by `{claude_project_id}`. `GET` retrieves the project's tags. `POST` sets or removes tags, and it does so by merging the changes into the tags the project already has. Values for keys that the request does not name are kept.

```
GET  /v1/organizations/apps/projects/{claude_project_id}/tags
POST /v1/organizations/apps/projects/{claude_project_id}/tags
```